**Retrieving one prompt with your own values filled in (Python MCP client)**

When a Python client wants a particular prompt from a Model Context Protocol (MCP) server, it must say which prompt it means and supply the values to interpolate. The name identifies the prompt, and a string-to-string dictionary carries the arguments. After the session answers, the useful content is in `result.messages`, so that field is what the client returns. The method that performs these steps is `get_prompt`:

```python
async def get_prompt(self, prompt_name, args: dict[str, str]):
    result = await self.session().get_prompt(prompt_name, args)
    return result.messages
```